**Describing tools with Zod in the Claude TypeScript SDK**

TypeScript developers can declare a tool's inputs in a short Zod schema instead of handwritten JSON. Zod is a library for declaring and validating the shape of data. This approach works with the tool runner, the beta Claude SDK feature that manages Claude's tool calls and their results internally. Run `npm install zod` first, since the version must be 3.25.0 or newer. The recommended helper for the job is `betaZodTool()`, which comes from `@anthropic-ai/sdk/helpers/beta/zod`:

```typescript
import { betaZodTool } from "@anthropic-ai/sdk/helpers/beta/zod";
import { z } from "zod";
```